Smart-home commands flow from Claude straight to devices: the output follows a schema the developer defined, and any tool calls in it switch lights or adjust the thermostat. The developer plans to salvage whatever looks usable if the structure ever comes back wrong.

The Claude Messages API flags that situation with `stop_reason: "schema_enforcement_failed"`, which occurs in rare cases when the output doesn't match your schema. Salvaging is the wrong move here. Discard the response, and don't run its tool calls.

In Python, put the check ahead of anything that touches a device. Here `run_tool` is the application's own function:

```python
def dispatch(response):
    if response.stop_reason == "schema_enforcement_failed":
        return  # discard the response, run no tool calls
    if response.stop_reason == "tool_use":
        for block in response.content:
            if block.type == "tool_use":
                run_tool(block)
```

A response with the failed value never reaches the loop that executes commands.